A ride-sharing company is porting its driver-support bot from Python to several other services. The Python version falls back to ordinary full-history requests when the server can't hold a chat, and each port needs the same behavior.

The bot uses the SDK thread helper for message threads, a Claude API beta (header `message-threads-2026-08-12`). When a continue request still returns 404 right after a replay, the API might be unable to store the conversation. A setting chosen at helper creation makes the helper send it without `thread`, and otherwise the helper replays on every turn. The spelling differs by language:

| Language | Setting | Value |
| --- | --- | --- |
| Python | `unsupported_request_behavior` | `continue_unthreaded` |
| TypeScript, PHP | `unsupportedRequestBehavior` | `continue_unthreaded` |
| Java | `unsupportedRequestBehavior` | `CONTINUE_UNTHREADED` |
| C# | `UnsupportedRequestBehavior` | `ContinueUnthreaded` |
| Ruby | `unsupported_request_behavior` | `:continue_unthreaded` |
| Go | `UnsupportedRequestBehavior` | `BetaMessageThreadUnsupportedRequestBehaviorContinueUnthreaded` |